# Which native kit sits underneath?

Before approving an upgrade, a release manager at a fitness-class company has to record which Zoom versions her app's meeting feature must match. She reads the vendor's React Native documentation and finds a sentence naming a different Zoom product than the one her team installed.

The Zoom partner-built plugin in the anthropics/knowledge-work-plugins repository flags this. Its React Native Meeting SDK notes observe that crawled React Native docs include wording that the Meeting SDK wrapper is based on the native Video SDK version. The notes call this a likely docs wording issue, which is the plugin's assessment and is stated as probable, not certain.

Their advice is to align implementation to the Meeting SDK package/version compatibility docs. The release manager should therefore take her version pairings from the Meeting SDK compatibility documentation and set the Video SDK wording aside when filling in her upgrade record.